**`context_window` in the Claude Code status line JSON**

`context_window` describes the live context window for a Claude Code status line script. It holds `total_input_tokens`, `total_output_tokens`, `context_window_size`, `used_percentage`, `remaining_percentage` and a nested `current_usage` object. That nested object can be `null`, and both percentages can be `null` early in a session.

```json
"context_window": {
  "total_input_tokens": 15500,
  "total_output_tokens": 1200,
  "context_window_size": 200000,
  "used_percentage": 8,
  "remaining_percentage": 92,
  "current_usage": {
    "input_tokens": 8500,
    "output_tokens": 1200,
    "cache_creation_input_tokens": 5000,
    "cache_read_input_tokens": 2000
  }
}
```